Centralized management is a generally available Claude Enterprise feature that gives a parent organization its own admin console at admin.claude.com. The parent organization represents a company across its Claude Enterprise and Claude Platform organizations. In the console, admins manage company-wide settings once for the organizations under the parent. Those settings include single sign-on, directory sync (SCIM), domain verification, groups, and Compliance API keys.